Support for the `output-300k-2026-03-24` beta header spans three Claude families. The header enables up to 300k output tokens, and it applies on the Message Batches API.

- Opus: Claude Opus 4.6, Claude Opus 4.7, Claude Opus 4.8, Claude Opus 5, Claude Opus 5.5
- Sonnet: Claude Sonnet 4.6, Claude Sonnet 5, Claude Sonnet 5.5
- Haiku: Claude Haiku 5.5

The synchronous Messages API has its own max output limit, which is 128K tokens for Claude Opus 4.8 and Claude Haiku 5.5.